To project a company's top line in a discounted cash flow model, each year's revenue is the prior year's revenue grown by that year's rate: `Revenue(Year N) = Revenue(Year N-1) × (1 + Growth Rate)`. The chain begins at the most recent actual figure, taken from the last twelve months or the latest fiscal year. Next to the dollar amounts, the model shows growth computed back from them as `Growth %(Year N) = Revenue(Year N) / Revenue(Year N-1) - 1`. Claude follows this method under step 3 of the dcf-model skill in Anthropic's financial-services repository (model-builder plugin).